**Where is Zero Data Retention covered for async tools?**

*Quick one: where do I look up how async tools on the Claude Messages API relate to Zero Data Retention?*

Open the API and data retention page in the Claude docs and find the feature eligibility table. That table gives the Zero Data Retention status of async tools, the feature that lets your application answer a slow tool call with `status: "running"` and send the real result later.

HIPAA readiness is a separate matter with its own rule. For an organization that has HIPAA readiness enabled, async tools aren't available, and a request with the wait tool, a running result, or a late result gets a 400 error. For Zero Data Retention, go by the table.